Around 555k words, or about 2.5M Unicode characters, is the text that 1M tokens represents under the tokenizer introduced with Claude Opus 4.7. An older estimate of about 750k words per 1M tokens (roughly 150k words per 200k tokens) applies to models that predate that tokenizer. For sizing a large document set against Claude Haiku 5.5, Claude Sonnet 5.6, Claude Opus 5.6 or Claude Fable 5.2, the lower figure is the relevant one, and each has a 1M-token context window.